**Q: I heard JWT was deprecated at Zoom. Does that mean a Meeting SDK bot was supposed to rely on ZAK tokens instead?**

No. The timeline in the Zoom plugin's Meeting SDK bot authentication guide, part of Anthropic's knowledge-work-plugins repository, opens with a row labeled "Now" that reads "JWT signatures required; ZAK optional." That row describes the starting state, ahead of the guide's November 2025 and February 2026 entries. A JWT signature is the token generated from your SDK Client ID and Client Secret to authenticate the Meeting SDK. A ZAK (Zoom Access Key) token proves the bot is authenticated as a specific Zoom user, and at that starting point it was optional. The guide says the deprecated item is the JWT App Type, used for REST API authentication. The signature remains required.